On Claude Opus 5.5, a package-tracking bot can't be forced to call its lookup function, so its developer built the flow around letting the model choose. She hopes Claude Fable 5.2 lifts that restriction and wonders whether her reasoning settings need rework.

Neither changes. Claude Fable 5.2 and Claude Opus 5.5 both return a 400 error for forced tool choice, meaning a request that compels a tool call. Both also always use adaptive thinking, in which the model determines when and how much to think. The Messages API and tool use patterns are the same too, so these parts of her requests carry over as written.

```python
model = "claude-fable-5-2"
```

Other differences still need attention. For example, the default `effort` is `high` on Claude Fable 5.2 and `medium` on Claude Opus 5.5.